**Can we take just the storage half of Enterprise Frontier Safeguards and skip doing reviews ourselves?**

No, the two parts come together. Enterprise Frontier Safeguards (EFS), in beta for eligible organizations, includes customer-owned storage and review by your own team. The storage is a bucket that receives Sealed Safety Data, meaning prompts, responses, and model reasoning encrypted in Anthropic's format. The review covers Safety Cases, the flagged cases that automated safety monitoring finds, and it falls to people at your organization.

EFS is the right fit when you want Claude's most capable models but need that Sealed Safety Data to stay in your own cloud account. Choosing it for the storage means taking on the review work as well.